A game studio that generates character dialogue with the Claude API finds a four-day gap in its activity history. A developer suspects someone switched recording off in Claude Console and starts searching team chat for a confession.

The Compliance API's Activity Feed, its record of who did what and when, already holds the answer. Each time the Compliance API is turned off or back on in Claude Console, the change is recorded as an `org_compliance_api_settings_updated` activity. It shows who changed the setting and when, so the developer should look for that activity around both edges of the gap.

This works because the activity is an exception. The disable is recorded even though other activity is not recorded while the Compliance API is off. Access Transparency events are a second exception and are also recorded during that time.